**Q: My benchmark shows message threads on the Claude API make no difference. I run it from my own machine and start the timer once the request has gone out. Is the feature useless?**

Your setup hides the effect. A message thread removes the repeated upload of the conversation, since calls after the first send only their new messages. A timer that starts after the request has gone out leaves the upload outside the measurement.

Make two changes. Start the clock before the request is sent, and measure over production's uplink rather than your own machine's connection. Without both, the timing misses the very cost the thread removes. If your prompts are short, the corrected result may still be too small to tell.